**The Context field and Context tab in Claude Code Projects**

The **Context** field in the **New project** dialog, and afterward the project's **Context** tab, are where you add files and folders for threads in a Claude Code project to read. Uploads at claude.ai/code or in the desktop app can include up to 1,000 files and 2 GB at a time. A single file can be up to 480 MB. Projects, in which Claude runs tasks as parallel threads, are in public beta on Pro, Max, Ultra, Team, and Enterprise plans.